**`/new` in the Claude Code command menu**

`/new` is an alias of the Claude Code command `/clear`, meaning a second name for the same command. When you type it, the `/` command menu highlights `/clear`:

```
/new
```

The menu's highlighting compares your letters with each command's aliases as well as its main name, so the alias leads to the command it stands for. Pressing `Enter` then runs the highlighted `/clear`. This highlighting behavior requires Claude Code v2.1.236 or later.